A ferry operator's timetable assistant on Azure was set up from notes written for Microsoft Entra v2.0 tokens, but the app registration it reuses issues v1.0 tokens. With Workload Identity Federation, the assistant trades its Entra token for a short-lived Claude API access token, and four settings change for v1.0:

- **Issuer:** register `https://sts.windows.net/<TENANT_ID>/`, not `https://login.microsoftonline.com/<TENANT_ID>/v2.0`.
- **Wizard:** in the Claude Console's **Connect workload** wizard, set **Token issuer** to **v1 (sts.windows.net)**.
- **Audience:** `aud` is the identifier URI passed as `resource`, for example `api://<APP_ID>`, so the federation rule's `audience` takes that exact value.
- **Caller's client ID:** it appears in `appid`, not `azp`.

The federation rule is the record that lists the claims a token must carry. Its `oid`, `tid` and subject matches need no edits, because `oid`, `sub` and `tid` hold identical values in both versions. The remaining setup steps apply as they are.